**Someone told me I can just ask Claude to make a widget for my phone's home screen, and that it works on Android too. True? I'm on Pro.**

That's true. You can ask Claude to build custom widgets for an iPhone, iPad, or Android Home Screen, so Android is covered along with Apple's phones and tablets. Widgets are available in beta on Pro, Max, and Ultra plans, which means a Pro plan qualifies. To get started, update the Claude app. Anthropic announced the feature in a product update titled "Make your own phone widgets with Claude."